A database developer, Kwame, is storing a record for every skill that Terraform reports. His first plan is a fixed-width column for the key, plus a pattern check modeled on the values he sees today.

He has the right field in mind. In the `items` list returned by the `anthropic_skills` data source of the Anthropic Terraform provider (public beta), `id` is a String and is the unique identifier for the skill. The constraints are the risky part, because the provider's documentation warns: "The format and length of IDs may change over time." A strict width or pattern could therefore reject a valid identifier later. Kwame drops both checks and stores each value exactly as he receives it:

```hcl
data "anthropic_skills" "all" {}

output "skill_ids" {
  value = [for s in data.anthropic_skills.all.items : s.id]
}
```